The Safety population, in Anthropic's clinical-trial-protocol skill (anthropics/life-sciences repository), is all participants who received at least one dose, or a partial dose, of study intervention. They are analyzed as-treated, meaning according to the treatment actually received, and they form the primary population for all safety analyses. The skill also defines an Evaluable population, if applicable: participants with valid baseline and post-baseline measurements for a specific endpoint, used for sensitivity analysis of that endpoint.